**Answering a call that can't deliver its file**

A tool call to a Claude connector may name a non-empty file, carry no inline `data`, and not declare `upload` as an object in its settings for the experimental `io.modelcontextprotocol/files` MCP extension. An array doesn't count as an object here. Anthropic's TypeScript sample, run on `@modelcontextprotocol/server` 2.4.0, doesn't run the tool in that case. It reports the missing capability by throwing a `ProtocolError` whose code is `-32021`.

```ts
throw new ProtocolError(-32021, "This app can't send files to this connector, so the tool didn't run.", {
  requiredCapabilities: { extensions: { "io.modelcontextprotocol/files": { upload: {} } } }
});
```